`CLAUDE_CODE_ARTIFACT_AUTO_OPEN` is a Claude Code environment variable that controls whether the browser launches by itself after Claude Code publishes a new artifact. With the value `0`, Claude Code still publishes the artifact but does not open the browser automatically. A value exported in a macOS, Linux or WSL shell lasts for that terminal session:

```bash
export CLAUDE_CODE_ARTIFACT_AUTO_OPEN=0
claude
```